**We connect Claude to several MCP servers, and the tool name in our traces doesn't say which server answered. Is that recorded anywhere? And what is `anthropic.toolset.name`?**

The server has its own attribute. On the OpenTelemetry tool spans that the Claude API emits for MCP tools (`anthropic.mcp_tool_use`), `anthropic.mcp.server.name` holds the name of the tool's MCP server. On the Messages API, it matches the `server_name` of the `mcp_tool_use` block. Among tool spans, only the API's MCP tool spans have it, so an MCP tool span from the Anthropic SDK won't.

`anthropic.toolset.name` is a separate tool span attribute. It copies the `toolset_name` of the `tool_use` block, such as `computer`, when the block has one.